Because of `model_id_prefix`, a self-hosted Claude Managed Agents server on the `bedrock` provider may miss a model that is newer than the server's release. The mismatch arises when the model has no Amazon Bedrock inference profile whose ID starts with the prefix that you configured. Saving an agent that names the model then fails with `model is not supported`. Map the model ID to fix it, and restart your servers after changing the setting.